Proof that a timed agent job finished its work in self-hosted Claude Managed Agents doesn't come from the run being marked a success, since that mark is earned the moment a session opens and survives a later failed model call. The evidence is in the session history. A different failure, where a scheduled deployment stops opening sessions, is diagnosed with the server API key and the list of runs that have errors.